**Two events that report a `wag` token failure**

`session.error` and `agent.mcp_tool_result` are the events through which Claude Managed Agents reports trouble with a `wag` credential (workload authorization grant, beta): Anthropic could not get a valid token, or the MCP server rejected it. `session.error` is emitted if this happens while connecting, and the turn proceeds without that server's tools. `agent.mcp_tool_result` is emitted for a failure during a tool call, with `is_error` set (`isError` in Java and PHP, `IsError` in C# and Go).